An operations engineer at a furniture retailer sees that an agent is allowed to start workflow runs. Before approving it, she wants to learn which agents a run's plan can draw on and whether the plan may invent temporary ones.

In the Claude Managed Agents beta Sessions API, `BetaManagedAgentsSessionMultiagentWorkflowsEnabled` (the form with `type: "enabled"`) has two fields for this. `inline_agents`, a `BetaManagedAgentsMultiagentInlineAgents` value, says whether a run's plan can define inline agents, which are not saved. `predefined_agents`, an array of `BetaManagedAgentsSessionThreadAgent`, holds the full `agent` definitions of saved agents that a run's plan can use.

The enabled subagents object has fields with the same names, but those describe what the agent can spawn as session threads. In the workflows object, both fields describe what a run's plan can do.